**Q: Our staging install of an MCP tunnel (Claude Enterprise) has been shut down for weeks. Leave it out of the CA fingerprint check?**

No, include it. The check that follows revoking a setup token covers every install of the tunnel, stopped ones too, and installs that sit on the same cluster or host each count separately.

Target each one by its own identity when you print the fingerprint of its certificate authority (CA):

- **Helm:** the install's name and its cluster context.
- **Docker Compose:** the install's deployment directory.

A host that was added beside a running Docker Compose install uses the same CA as its first host. An Owner then compares all the fingerprints with **Certificates** on the tunnel's page.